**Going back to an earlier point in a Claude Code session**

To roll back code, conversation, or the two together in Claude Code, press `Esc` twice or run `/rewind`. The same control can summarize part of the conversation from a selected message. It works from checkpoints, the restore points created when a prompt starts a turn. Resuming a session later keeps them available, since they are saved with the conversation. Changes made by a Bash command stay in place unless Claude's file editing tools had already been used on that file in your conversation.